**Taking direct control of one project task**

Interrupting a running task in a Claude Code project, answering its permission prompt, or redirecting it all happen inside that task's thread, the session Claude started for it. While the thread is working, its send button is replaced by **Stop**, which interrupts it. The thread also has its own message box for steering, and it shows Claude's messages and current work. To get there, click the thread in the conversation or its **Threads** tab row, and it opens in the Overview pane. Projects is a public beta on Pro, Max, Ultra, Team, and Enterprise plans.